The Claude Academy course "AI Fluency for small businesses" requires access to a language model. Learners practice what they are learning throughout the course by working directly with one, so the first lesson includes an exercise called "Getting access to a language model". That exercise takes 5–10 minutes. The model can be Claude, Anthropic's AI assistant, or any other that the learner prefers.